**We already have a user profile for every person in our product. Five of them work at the same customer. Can I link all five to that company's Claude organization?**

No. In Linked billing, the Claude Platform OAuth beta feature that bills Claude API requests to a customer's Claude organization, each organization can be linked by only one of your user profiles. The customer's approval creates a connection between their organization and that single profile, so your five person-level profiles can't all hold it.

For this setup, Anthropic recommends creating one additional user profile that represents the customer's organization as a whole and linking that one. Your per-person profiles can stay in place, and you can continue to use them on requests that you pay for yourself.